Inheritance in Claude Tag, Claude's teammate role in Slack, runs downward through three levels: the organization's Slack defaults in claude.ai, then each Slack workspace, then each Slack channel. No single rule covers all settings, because each setting has its own. Instructions accumulate, so a channel's instructions add to its workspace's. The on/off setting works differently: a channel can turn Claude on while its workspace keeps Claude off. The Claude Tag API (beta, Claude Enterprise only) changes workspace and channel settings.